# One loop, seen from the model and from the client

A batch job in programmatic tool calling looks different depending on where you stand. This Claude API feature, which requires code execution version `code_execution_20260120` or later, lets Claude write code that calls your tools inside a code execution container. Suppose `claude-opus-5-6` is asked which sales region earned the most and writes this Python:

```python
regions = ["West", "East", "Central", "North", "South"]
results = {}
for region in regions:
    rows = json.loads(await query_database({"sql": f"<sql for {region}>"}))
    results[region] = sum(row["revenue"] for row in rows)

top_region = max(results.items(), key=lambda item: item[1])
print(f"Top region: {top_region[0]} with ${top_region[1]:,} in revenue")
```

## The model's side

The loop covers every region, totals the revenue for each, and prints only the winner. Model round trips fall from N, one for each region, to 1. Large result sets are reduced in code before anything goes back to Claude, and tokens are saved because Claude receives the aggregated conclusion in place of the raw rows.

## The client's side

Your application still runs `query_database`. When the code calls the tool, the API pauses and returns the pending programmatic `tool_use` blocks. You answer with a continuation request whose last user message has a `tool_result` for every pending call, all in that one message. The script then resumes where it left off and handles the data.

The response to a continuation has two possible outcomes: another pause with more programmatic `tool_use` blocks, or a completed code execution after which Claude continues the turn. A single model round trip therefore doesn't imply a single API request. Write the client to repeat the continuation step for as long as responses keep pausing, and to pass the paused response's `container` ID each time, since the API rejects the request without it.